Four failures in a row sit in the run history of a sports-league app's fixtures agent, each marked `session_creation_rejected_error`. The job still shows as active, which puzzles the developer, who has seen other errors put it on hold.

Her scheduled deployment in Claude Managed Agents (beta, header `managed-agents-2026-04-01`) has `async_tools` set to `{"type": "enabled"}`, so each session it starts runs with async tools. When a run's session can't use them, that run fails with `session_creation_rejected_error`, and the deployment isn't paused. If runs keep failing like this, the remedy is to update the deployment and turn async tools off. In Python:

```python
client.beta.deployments.update(
    deployment.id,
    async_tools={"type": "disabled"},
)
```

Sessions copy the value at start, so the change applies from the next run. Sending `null` for `async_tools` returns a 400 error.